**We use Managed Agents instead of calling the Messages API directly, so I assumed safety classifier refusals were switched off for us until we enabled them. True?**

No. Classifier refusals, where a safety check on the request or response declines it, are always on in both the Messages API and Managed Agents for the models that support them. What varies is coverage: they are available or in beta on select models, depending on the API. On the Claude API, the status is Available for the Messages API and Beta for Managed Agents.

In Managed Agents, a refusal ends the agent's turn and the session goes idle. Treat the turn as refused when the idle event's `stop_reason` or `stop_details` has the type `refusal`.